**Q: How often does Spotify deploy to production?**

About 4,500 times a day, as of the Office Hours interview that Anthropic's Boris Cherny held with Niklas Gustavsson, Spotify's Chief Architect and VP of Engineering. Gustavsson's words were: "We make something like 4,500 production deployments every day." He gave the number while agreeing with Cherny that going faster demands more investment in reliability. That volume, he said, creates a lot of opportunities for things to go wrong. For that reason Spotify needs good practices for making sure that everything shipped into production has the quality the company wants.